Usage limits on a Claude plan are untouched when you read the summary of your month, but they do apply once you begin chatting from it. The summary is the monthly recap on the Reflect page, shown to Free, Pro, Max and Ultra users who have memory on. Looking at it uses none of your plan's allowance, while a conversation launched from a suggestion on that page is counted the same way as a regular chat.